Priya runs IT for a logistics company whose staff use Claude Desktop with the company's own model gateway. The software team now wants Claude Code, and she would like to control it from the place where she already configures the desktop app.

The Enterprise Admin Console covers this for Claude Desktop third-party (3P) organizations. It can administer settings for Claude Code in the terminal and in VS Code. Each developer signs in to the organization from Claude Code. Claude Code then applies Priya's console settings as managed settings, and it sends model requests to the provider or gateway saved on the console's **Connection** page, under **Organization settings > Desktop 3P**.

The settings depend on that sign-in. A developer who doesn't sign in, or who uses other credentials, doesn't get them. Developers also need Claude Code 2.1.336 or later and the same version of the VS Code extension.